A consultant who advises local restaurants on their websites is writing a short internal guide for her two assistants. She wants a complete, exact list of what they can call when they use Claude to check how clients' sites fare in AI assistants.

The Website Auditor plugin on the Claude marketplace lists 14 tools:

```
get_sample_audit
get_ai_visibility
run_audit
get_changes
compare_competitors
track_site
untrack_site
list_tracked_sites
get_monitoring_status
get_benchmark
get_recommendations
generate_schema
get_report
check_upgrade_status
```

Two deserve a note in her guide. `get_sample_audit` needs no API key and returns a complete sample report shaped exactly like a real audit, while `check_upgrade_status` reports a user's standing given any valid key. She should also record that auditing one's own site needs a Website Auditor subscription at $10/month.